**`az keyvault key set-attributes` in place of `az keyvault key create`**

`az keyvault key set-attributes` takes over from key creation when you bring an existing Azure Key Vault key, of a supported type, to Claude's customer-managed encryption keys (CMEK). Run it in the Azure CLI or Cloud Shell:

```bash
az keyvault key set-attributes \
  --vault-name <your-vault-name> \
  --name <your-key-name> \
  --ops wrapKey unwrapKey \
  --tags anthropic-org-<ORGANIZATION_UUID>=true
```

It substitutes for that single step only. Creating Anthropic's service principal and assigning it the role on the key remain necessary. The command overwrites the current version's tags, so add any you need to retain.